Freya is testing her editor plugin on a fresh laptop where no skills are installed. Her prompt template still prints the paragraph about loading skills, followed by an empty list, and the loader tool is registered with nothing to choose from.

An agent that supports Agent Skills should handle this case by saying nothing. When discovery finds no skills, it omits both the skill catalog (the list of names and descriptions shown to the model) and the behavioral instructions that normally accompany it. It doesn't show an empty block like this:

```xml
<available_skills/>
```

It also doesn't register a skill activation tool that has no valid options. Either one would confuse the model. Freya adds a check after discovery, so the catalog, the instruction block and the tool appear only when at least one skill exists.